**Adding someone to a private channel also extends tool access**

Each person who joins a private channel can ask Claude for anything that Claude's account is able to read in the tools connected to that channel. If a billing system is connected to a private finance channel, for instance, every member can reach what the account can read in it. For this reason Claude Tag users should treat channel membership as the access list for those tools and keep it tight.